At a coding bootcamp, students should enter the group they were placed in and be able to call for support. Malik, who maintains the bootcamp's Windows client, also wonders whether anyone can enter a group without being placed in it.

Two separate breakout room roles in the Zoom Windows Meeting SDK cover these cases, according to the breakout rooms guide in the partner-built Zoom plugin, which lives in Anthropic's knowledge-work-plugins repository.

The Attendee role, with the interface `IBOAttendee`, joins the assigned breakout room and requests help from the admin. It fits Malik's students, since a regular participant typically holds Attendee together with Data.

The Assistant role, with the interface `IBOAssistant`, can join any breakout room without assignment. The guide calls it a minor role. Malik's `IMeetingBOControllerEvent` listener receives the two interfaces through `onHasAttendeeRightsNotification` and `onHasAssistantRightsNotification`.